**Preventing a look-alike marketplace from being suggested**

If Claude Code trusted marketplace names alone, an unrelated source could register under a name an administrator had approved and get its own plugins suggested across the organization. Claude Code blocks this by checking the source as well. On a machine where the approved name points to a different source, or where the marketplace was never registered, no plugin suggestions from it are shown. The check applies to names allowlisted in the managed setting `pluginSuggestionMarketplaces`.